A product manager named Tobias keeps hearing his engineers mention Claude Code in stand-ups. He nods along but could not say what the tool is or how it does its job. He has no plan to install anything yet and only wants the background.

The opening part of Claude Code 101, a course on Claude Academy, covers those two questions. That part is titled "What is Claude Code?" and holds two lessons. The first carries the same name as the part, "What is Claude Code?", and the second is "How Claude Code works". Tobias can take these two lessons and stop there for now, because installation comes later, in the course's next part, "Your first prompt".